A fiction-writing app offers an "edit my earlier prompt" button and a "try a different direction" button. The developer's first attempt points a new request at an older response's ID, hoping to fork the story from there.

Message threads on the Claude API (beta, header `message-threads-2026-08-12`) do not fork. A thread keeps a conversation on the server and is append-only. Each response `id` can be continued once, so `previous_message_id` should always be the thread's latest response `id`.

Both buttons need a new thread. The app takes its own saved copy of the conversation, applies the edit or cuts the history at the branch point, and sends that full conversation with `system`, `tools` and `"thread": {"type": "create"}`. Later turns continue from the `id` of the new response, then from each newer `id` in turn.